Four details start the process of turning a training idea into finished material: what the topic is, what the goals are, who the audience is, and how deep the coverage should go. A user gives Claude that description and an outline is created in Articulate, where the user opens and checks it. The full content of the interactive training is generated afterward. This describe, review and generate workflow is how the Articulate plugin in the Claude marketplace is used.